**When Claude runs code for me, is it online? Could it install a library it's missing?**

That depends on your network egress settings, which govern outbound internet access from the sandbox used by code execution and file creation. With network access, Claude can download and install packages from approved package managers such as npm and PyPI, and reach resources needed for file creation and analysis. With **Allow network egress** toggled off, it works with pre-installed packages only. Defaults vary by plan: network access is enabled on Free, Pro, Max and Ultra, enabled for package managers only on Team, and disabled on Enterprise. Team and Enterprise owners can change the setting.